**Our team has separate staging and production workspaces. At what level do code execution containers live: the whole organization, or something narrower?**

They live at the workspace level. A container created by the Claude API's code execution tool is scoped to the workspace of the request, following the same rule as the Files API. If you already keep Files API usage separate for staging and production, handle container IDs the same way and store each ID alongside the workspace whose request produced it.

The word "workspace" has a second meaning here that is easy to confuse with the first. Inside the sandbox, the workspace directory is the area that code is allowed to access, with 5 GiB of storage. Scoping refers to the workspace your API request belongs to.